**Does "connected" mean my tunneled MCP server's tools are tested too?**

*I've run plenty of OAuth integrations, and our connector for an MCP server behind a Claude Enterprise MCP tunnel shows as connected in claude.ai. I take it that covers the server's tools as well?*

Treat the tools as a separate check. The connected status, which appears after you sign in and approve access, verifies the OAuth sign-in for that connector. To check the MCP server's tools too, test the tunnel with a tool call. A full verification therefore has two steps. First, connect the connector from your own connector settings on a device that can reach the authorization endpoint (the browser's sign-in URL). Second, run the tool-call test through the tunnel.